**Halfway through upgrading our self-hosted Claude Managed Agents Compose stack, we hit `required variable CMA_PG_USER is missing a value`. Can I just define the variable in `.env` and move on?**

Not on an upgrade. The correct response to that `docker compose up` error depends on whether the install is new or existing.

For a stack that you're upgrading, leave the line out of `.env` and follow the upgrade fix for a missing `CMA_PG_USER` instead.

Only a new install gets the quick edit. There, you add this line to `.env`:

```text
CMA_PG_USER=cma_server
```

Then you start the stack again:

```bash
docker compose up --build -d
```

Since yours is an existing stack moving to a newer release, that edit isn't the fix for you, even though the error text is identical in both cases.